Before implementing a call to the Zoom Number Management API, a developer should open that operation's page on Zoom API Hub and confirm the exact OAuth scopes. The reason is that each operation defines its own scope names, and these are frequently granular. This advice comes from `number-management.md`, the Number Management reference of the Zoom plugin in Anthropic's `anthropics/knowledge-work-plugins` GitHub repository.